**Best way to run Claude Code in VS Code?**

*New to this. I use VS Code. What's the recommended setup?*

Install the Claude Code extension, which is the recommended way to use Claude Code in VS Code. It gives you a chat panel beside your files, where Claude can read, create, and edit project files and run commands, and you can review its plans and edits in the editor.

You need VS Code 1.94.0 or later, plus either a Claude plan that includes Claude Code or a Claude Console account if you pay for API usage. The extension includes its own copy of Claude Code for the chat panel, so after installing you only have to sign in.